**I figured `initial_events` on a Claude Managed Agents session takes anything I could send later, so I planned to preload a custom tool result. Any problem with that?**

The create call will reject it. A session's `initial_events` accepts exactly two event types, `user.message` and `user.define_outcome`, with a maximum of 50 events. The tool-result kinds are refused because no agent turn exists yet for them to answer: that covers `user.custom_tool_result`, `user.tool_result` and `user.tool_confirmation`. `user.interrupt` is refused for a related reason, as there is no turn to stop. If the data you wanted to preload is simply context for the task, include it in a `user.message`. One refused event fails the whole request, and no session is created.